A laundromat chain's text-message assistant tells customers when dryers free up, using Claude through the `anthropic` Python SDK. Its developer, preparing to move from 0.x to 1.x, finds only two network settings in the whole codebase and wonders whether they need rewriting:

```python
from anthropic import Anthropic

client = Anthropic(timeout=30.0, max_retries=3)
```

They do not. Version 1.x sends its HTTP traffic through `httpx2`, the maintained fork of the `httpx` library. The fork is API-compatible, with the same classes and the same behaviour. The upgrade only touches `httpx` objects that cross the SDK boundary, meaning objects the project hands to the SDK or gets back from it. A float and an integer are plain values, so this client needs no HTTP-related edit. Had the developer passed an `httpx.Timeout` object or a custom `httpx.Client`, that object would have to come from `httpx2`.